"A new form of test time compute" is Boris Cherny's phrase for having Claude direct many subagents on one task. Those subagents may run side by side or one after another, possibly with extra rounds of adversarial verification when the task calls for them. Cherny, Claude Code's creator, said he starts this by telling Claude to "use a workflow," and Fable carries it out. In his Office Hours conversation with Ramp's Rahul Sengottuvelu and Austin Ray, he called the technique a dynamic workflow.